chase-overdue-invoices, a skill in the Claude marketplace plugin "[Retiring] Intuit QuickBooks", sends payment reminders for invoices with the tone matched to each invoice's aging. Its description says to "ALWAYS use this skill" when the user asks for things like "send a reminder", "send reminder to invoice" or "remind about invoice". The plugin's connector is retiring and stops working in January 2027.